**My prompt never mentioned subagents, yet the Claude API orchestration mode example launched a batch of them. Bug?**

That is the intended behavior. The Python example runs `claude-opus-5-6` at `xhigh` effort with the mode on from the start. The description of its Workflow tool, which fans subtasks out to parallel subagents, grants standing consent: while the mode is on, the model may run a workflow for a substantive task without asking.

Expect three stages. The model scouts with a few bash commands, dispatches the Workflow tool unprompted, and synthesizes the subagent reports into a final answer. Trivial or conversational requests are the exception. The mode reminder, a mid-conversation system message, tells the model to handle those solo. Fan-out multiplies token usage, so reserve the mode for work that justifies the cost.